**Q: I figured I could point a Bedrock Managed Agents session at a PDF or screenshot by link or file ID in my first message. Does that work?**

It doesn't. In user messages for Claude Managed Agents sessions on Amazon Bedrock (beta API), such as the `initial_events` of `POST /anthropic/v1/sessions`, Amazon Bedrock does not take images or documents by URL or by file ID. Images go directly as base64 data. Documents go directly as base64 data or as text, and a base64 document must be a PDF with `media_type` set to `application/pdf`. This is a `user.message` event carrying one:

```json
{
  "type": "user.message",
  "content": [
    {
      "type": "document",
      "source": {
        "type": "base64",
        "media_type": "application/pdf",
        "data": "<base64-encoded PDF>"
      }
    },
    {"type": "text", "text": "Summarize this report."}
  ]
}
```